`ant profile set workspace_id wrkspc_01... --profile <name>` updates the workspace recorded in a profile's config, and the credentials already issued to that profile stay bound where they were. This matters in `ant`, the Anthropic CLI, because the Claude API shows only resources in the token's workspace. A second login under the same profile mints a token for the new target:

```sh
ant profile set workspace_id wrkspc_01... --profile <name>
ant auth login --profile <name>
```